**Q: I've written plenty of daemons, and a `while (running) { sleep(500ms); }` loop always keeps the process alive. That should be enough for Zoom Video SDK callbacks on Linux too, shouldn't it?**

It isn't enough here. The Zoom Video SDK for Linux internally uses Qt/GLib for event dispatching, so with a while/sleep loop `onSessionJoin` and all other delegate callbacks never fire. The Zoom plugin's Linux troubleshooting guide, in anthropics/knowledge-work-plugins, says that you must run a GLib main loop:

```cpp
#include <glib.h>

static GMainLoop* loop = nullptr;

gboolean timeout_callback(gpointer data) {
    return TRUE;
}

loop = g_main_loop_new(NULL, FALSE);
g_timeout_add(100, timeout_callback, loop);
g_main_loop_run(loop);

if (loop) g_main_loop_quit(loop);
```

The pattern creates the loop with `g_main_loop_new`, registers a timeout callback that returns TRUE, runs the loop with `g_main_loop_run`, and stops it with `g_main_loop_quit`.